An administrator of a small Minecraft server wants a castle at the spawn point. Some of her builders place blocks by hand, while others work with the tools Litematica and WorldEdit, so she needs a plan that serves both groups. The House Blueprints for Minecraft plugin, listed in the Claude marketplace, returns a plan with four parts once she tells Claude what to build. There is a picture of the build, the list of blocks, every layer from the ground up, and a schematic file for Litematica or WorldEdit. The hand builders can look at the picture, gather blocks from the list and follow the layers upward. The others can take the schematic file.